MagicSchool uses Claude to power its student-facing AI experiences, according to Keanon O'Keefe, the company's Senior Product Manager for AI Trust, Safety, and Quality. These include, but are not limited to, tutoring tools, study tools and chatbots. O'Keefe said the K-12 platform's new safety moderation layer was rolled out as part of the existing interface, bringing better signals and responses for crisis. It was not released as a separate, bespoke tool for students.